Efficient, effective, ethical and safe: these four qualities describe the way of using AI that Claude Academy teaches to small business owners. A person who can work with AI in ways that meet all four has the ability that the course "AI Fluency for small businesses" calls AI Fluency, a term that learners can define by the end of the opening lesson.